While reading his command log, Tomás, a site reliability engineer, finds `rm -rf /tmp/build`. His guardrail was supposed to stop that, and the directory is in fact intact.

Nothing failed. His Claude Code settings register two `PreToolUse` hooks, which are commands that run before a tool call executes:

```json
{
  "hooks": {
    "PreToolUse": [
      {
        "matcher": "Bash",
        "hooks": [
          {
            "type": "command",
            "command": "jq -r .tool_input.command >> ~/.claude/bash.log"
          },
          {
            "type": "command",
            "command": "\"$CLAUDE_PROJECT_DIR\"/.claude/hooks/block-rm-rf.sh"
          }
        ]
      }
    ]
  }
}
```

Claude Code executes matching hooks in parallel. The guardrail script denied the call, so the command was blocked, but the logger had already written its line to `~/.claude/bash.log`. One hook's `deny` should never be counted on to suppress the side effects of another hook. Tomás should read this log as a list of attempted commands, including blocked ones.